**Planning next year's roadmap. We call three different Claude models, and I need the earliest date each could be switched off. Does Anthropic commit to that anywhere?**

It does, on the "Model deprecations" page of the Claude Platform docs: https://platform.claude.com/docs/en/about-claude/model-deprecations. That page records retirement commitments for every Claude model, so all three of yours are covered there, along with each one's lifecycle status.

Claude Fable 5 shows what such a commitment looks like. It was released on June 9, 2026, and its retirement is "not sooner than June 9, 2027." Read that wording as a floor: the model won't be retired before that day, but the date is not itself an announced shutdown.